A bookkeeping agent fetches an invoice, then unexpectedly pulls a second vendor's ledger. The developer wants to know what Claude made of the invoice before that second call.

Reasoning between tool calls is called interleaved thinking, and the Messages API can return it in summarized form. The step is to set `display` to `"summarized"` in the `thinking` parameter. In the Python SDK, with a model such as `claude-opus-5-6`:

```python
thinking={"type": "adaptive", "display": "summarized"}
```

The developer then reads the thinking blocks in every response of the tool loop, not just the first. When a request returns a tool result to Claude, the response can open with thinking about that result. For this agent, the response that follows the invoice result is the place to look.